**How shared deployment state is read, advanced and deleted**

A state file shared by Claude Code slash commands can be loaded with the `@` file reference syntax, as in `@.claude/deployment-state.local.md`, advanced as the work proceeds and deleted at the end. It becomes 'validated' under a command allowed `Read, Bash`, then 'completed' under one allowed `Read, Bash, Write`. A final command, allowed only `Bash`, removes it:

```markdown
Removing deployment state...
rm .claude/deployment-state.local.md
```

These are, in order, the validation, execution and cleanup commands of the deployment workflow example that the plugin-dev plugin's command-development skill gives in advanced-workflows.md.